Four of Anthropic's tools reached version 2.0.0 in one set of major releases: the Python, Go and Ruby SDKs and the ant CLI (command-line interface). Two others, the TypeScript SDK and the PHP SDK, reached 1.0.0. The Java SDK became 3.0.0, and the C# SDK carries the highest number, 13.0.0. Although the numbers differ by language, all eight releases have the same default, which is to send API version 2026-10-21.